The extractor is the runtime stage that calls Claude in Anthropic's cookbook "Content policy enforcement with Claude". It reads each submission, both text and image, into typed fields with one API call. That call is the entire per-review cost. The extractor does not decide the verdict; a separate rule engine, which makes no model calls, applies the rules to the fields that it produced.